Building a custom dashboard for each ad-hoc data question is no longer necessary for employees at L'Oréal, who can now pose such questions directly in natural language. The change comes from the company's conversational analytics system, which is built with Claude as the orchestrator of specialized agents and is described in the Claude Platform customer case study on L'Oréal.